**Q: I assumed that adding AI CRM by MakeBox to Claude gets me a MakeBox CRM plan along with it. Is that how it works?**

No. The plugin's Claude marketplace listing describes the MakeBox CRM plan as separately sold. What the plugin includes for getting started is a component called ai-crm-setup, which guides a user down one of two paths. The first is connecting an existing compatible CRM (customer relationship management) location to MakeBox MCP, the route the plugin uses to work with an authorized location. The second is finding a MakeBox CRM plan, which is a separate purchase. The first path carries a condition: the location you already have must be a compatible one.